**Q: Our team leaves comments like "@claude fix this" and the runs drag on. Can we bring the bill down just by changing how we ask?**

Yes. Clearer context lowers both costs of the Claude Code GitHub Action: the GitHub Actions minutes that the runner uses and the tokens that Claude consumes. Three habits help.

Make each `@claude` request specific, so that Claude finishes in fewer turns. "@claude fix the off-by-one error in the pagination helper" gives it more to work with than "fix this".

Set up issue templates, so the relevant context is already in the issue when Claude starts.

Finally, trim `CLAUDE.md`, the project guidelines file in your repository root. Claude reads it on every single run of the action, which is the reason to keep it concise.